**Ending a terminated employee's Claude Enterprise access in the right order**

Access has to stop now and stay stopped, so both live sessions and future sign-ins need handling. Begin in the identity provider by signing the person out there. Next, sign them out of Claude. The early steps matter because a session that is already open might survive if you only disable the account. The final step is the one that keeps them out: either remove the member from the Claude Enterprise organization or, where single sign-on is required, disable their identity provider account.